**Stopped does not always mean resumable**

A Claude API response can stop at its output limit, at the server timeout or with `pause_turn` and still offer no token. Python code therefore tests more than the kind of stop. It verifies that stop details are present on the response `paused`, matches their type against the three pausing values, and pulls out the resumption object. The last test, `resumption and resumption.type == "available"`, decides whether to send a Resumable Messages (beta) resuming request.

```python
resumption = None
if details := paused.stop_details:
    match details.type:
        case "max_tokens" | "server_timeout" | "pause_turn":
            resumption = details.resumption

can_resume = resumption and resumption.type == "available"
```